Keeping the connection open between verdicts takes one line in a Python handler: `protocol_version = "HTTP/1.1"`. The rest of the handler reads `Content-Length` bytes and writes back an allow verdict with status 200:

```python
# server.py
from http.server import BaseHTTPRequestHandler, ThreadingHTTPServer


class AllowHandler(BaseHTTPRequestHandler):
    protocol_version = "HTTP/1.1"

    def do_POST(self):
        length = int(self.headers.get("Content-Length", 0))
        self.rfile.read(length)
        body = b'{"action": "allow"}'
        self.send_response(200)
        self.send_header("Content-Type", "application/json")
        self.send_header("Content-Length", str(len(body)))
        self.end_headers()
        self.wfile.write(body)


ThreadingHTTPServer(("", 8000), AllowHandler).serve_forever()
```

This is a minimal server for Inference hooks, a Claude Enterprise-only feature. Unsigned requests pass through it, so signature verification must come before enforcement. Expose it at a public `https://` URL, for example behind your own TLS-terminating reverse proxy, and avoid reverse tunnels.